**The hard tail of a workload**

The hard tail is the group of most difficult tasks in a workload, and it is where higher effort on the Claude API earns its extra cost. Easy tasks produce the flattest cost-quality curves, with little separating one effort setting from another. An effort sweep, which runs one sample at several `output_config.effort` values, should for that reason contain at least one case already known to be hard.